Before a §512(c)(3) DMCA takedown notice is drafted in Anthropic's ip-legal plugin, five steps come first: the work is identified, the infringing material is identified, fair use is tested at a gate labeled *Lenz*, good-faith belief is addressed, and accuracy and authority are covered. Drafting follows, then a loud gate on perjury and §512(f) ahead of delivery, and finally the output is written. That sequence is send mode in the anthropics/claude-for-legal repository, invoked as:

```
/ip-legal:takedown --send
```